**`tab_id`: a hint, or binding?**

Binding. When you write a driver for Claude's browser use tool by subclassing `BetaAbstractBrowserToolset20260801` (beta, in the Python and TypeScript SDKs), every member that takes a `tab_id` must act on the tab it names. If your driver has two tabs open and a call's `tab_id` points at the background one, perform the action on that background tab, even though the other tab is active.

A related rule governs the state report from `_browser_state` (`browserState` in TypeScript): it lists every open tab, with exactly one marked active when any tab is open.